**My Zoom Rivet app starts up fine, `client.start()` returns without complaint, but none of my event callbacks ever fire. What's going on?**

The "Rivet Common Issues" guide in the Zoom plugin's `rivet-sdk` skill (in Anthropic's knowledge-work-plugins repository) files that exact symptom under webhooks never reaching handlers. A successful `client.start()` with silent callbacks points to events not arriving at your code. Two of the guide's checks concern the endpoint URL configured in the Marketplace. First, confirm that the URL points to the correct module port. Second, confirm that the endpoint includes the `/zoom/events` suffix. The same entry also lists checks on `webhooksSecretToken` and the ngrok forward.